A fifth-grade teacher types a quick request between classes: she wants tiered versions of OpenSciEd "G5 U2 L3." She has given a position in the curriculum, in shorthand, and no title.

That is enough for the most precise lookup in the `k12-lesson-differentiation` skill from anthropics/k12-teacher-skills. When a lesson's curriculum position is known, the skill tells Claude to call the Learning Commons Knowledge Graph tool `find_curriculum_lessons` with `author="OpenSciEd"` and the `ordinalName` mode, and to prefer that mode whenever it is available.

Abbreviations must be expanded before the value is passed, so G5 U2 L3 becomes:

```
ordinalName="Science Grade 5, Unit 2, Lesson 3"
```

The position counts as known if the teacher names the lesson by position, as she did, or if the unit and lesson numbers are visible in an uploaded or fetched lesson.